**`cleanupPeriodDays` and Claude-written mods**

`cleanupPeriodDays` determines when Claude Code removes a session's mods folder: the folder is deleted once it's older than that setting. The mods folder, `~/.claude/dev-mods/` followed by the session's ID, holds the mods (event-handling plugins) that Claude wrote, and each of them loads only in the session that made it. To keep one, copy its directory to a location of your own, such as `~/mods/git-branch`. Mod creation needs Claude Code v2.1.287 or later.